An engineer at a hotel chain maintains a booking-lookup MCP server that Claude reaches through an MCP tunnel in Claude Enterprise. The tunnel stack is installed on two clusters. She wants an old-looking certificate entry removed and has drafted a message asking an administrator to do it, having checked neither cluster.

One step comes before that message. She prints the fingerprint of the certificate authority (CA) for each install, and only then asks an Owner, meaning an Owner or Primary Owner, to revoke a CA. Each 64-character hexadecimal fingerprint identifies which CA under **Certificates** on the tunnel's page belongs to that install. Checking both clusters matters because requests fail immediately on any install that still uses a revoked CA. If her tunnel runs a release before 3.0.0, she asks the Anthropic account team for the fingerprint and has no certificate revoked until then.